An IT administrator at an architecture firm gets a ticket from a designer. On her personal Claude Pro account, the designer was asked whether Anthropic could use audio from her spoken conversations. In the firm's Team workspace she can't find a way to do the same, and she assumes something is misconfigured.

Nothing is broken. Sharing voice recordings with Anthropic, which covers both voice mode and dictation, is available on Free, Pro, Max, and Ultra plans. It isn't available on Team and Enterprise plans, or to organizations with zero data retention (ZDR). The administrator can close the ticket with that explanation. If the designer wants to help improve voice mode and dictation, she can share recordings from her personal Pro account in Claude for iOS or Android, the only platforms where sharing is currently offered.